**Sharing a Claude chat that used Personal Finance accounts**

*I asked Claude about my spending using my linked accounts in Personal Finance. I heard tool data gets hidden when you share a chat, so my numbers won't appear, correct?*

That's not correct, and your numbers can appear. Raw tool call data does stay out of a shared snapshot, but the conversation itself is shown. When Claude has used your linked accounts in Personal Finance, the snapshot displays your messages and Claude's responses, and any figures from your accounts that are in them come along. A chart or artifact that Claude made can show up as well, with its figures intact. Read through the chat with that in mind before you create the link.